There are two places to give a claude.ai project a label like `cost_code` with the value `CC-4410`: claude.ai itself or the Admin API. A Claude Enterprise organization has to do this, and has to have access to project tags, ahead of asking for spend per code. The support article "Track spend by cost code with project tags" explains who has access, how to set up tags, and which products record a project. These steps prepare the organization for the Usage and Cost Analytics API's beta reports by project tag.